**Covering CI and WSL when deploying an LLM gateway**

A Claude Code LLM gateway rollout through managed settings leaves some environments needing separate attention. On a CI runner, the gateway address and the credential must be present in the runner's own environment, with the address given as `ANTHROPIC_BASE_URL`. On a managed Windows machine, Claude Code running under WSL doesn't pick up the Windows managed settings unless one setting allows it: `wslInheritsWindowsSettings` has to be `true`.